**Glossary: Fields and Names in Managed Agents Webhooks**

Webhooks are signed HTTPS POST requests that Anthropic sends when a Claude Managed Agents resource changes state. In the Python SDK, `client.beta.webhooks.unwrap()` verifies and parses them. The entries below cover names that are easy to confuse.

**`id` (top level) and `webhook-id` (header).** Both hold the same value, which identifies the event rather than the delivery. One event can reach an endpoint several times, and every attempt repeats this ID, so it is the key for discarding duplicates.

**`created_at` (payload).** The moment the event occurred.

**`webhook-timestamp` (header).** The moment of one delivery attempt. Anthropic stamps it afresh each time it tries, which lets a retry pass the SDK's check that rejects payloads more than about five minutes old. It should not be recorded as the event time.

**`data.type` (payload).** The kind of event. These values belong to a namespace of their own, separate from the event types on the server-sent events (SSE) stream, so SSE constants do not belong in a webhook handler. Two pairs show the difference:

| Webhook `data.type` | SSE event type |
|---|---|
| `session.status_idled` | `session.status_idle` |
| `session.outcome_evaluation_ended` | `span.outcome_evaluation_end` |

**`disabled_reason` (endpoint).** Set when Anthropic automatically stops delivering to an endpoint. Its text names which of three triggers applied: a redirect response, a URL resolving to a non-public IP, or failures that continued for a sustained period. Any of the three can be undone in the Console, where endpoints are managed under Manage -> Webhooks, but the events emitted while the endpoint was off are not replayed.